**Q: Access is restricted, yet Claude replied to a post from one of our Slack workflows. How did that get through?**

The Claude Tag access toggle covers messages that people send themselves. A post from an app, a bot, or a workflow isn't in that category, so Claude can still reply to one that includes `@Claude`, even with the restriction on.

This is true of the toggle on both plans: **Restrict to roles with Claude Tag access** on Enterprise and **Restrict to your organization** on Team. If your workflow's message contained `@Claude`, the reply you saw is expected and doesn't mean the setting failed. When you review who or what can prompt Claude, look at automated posts that mention it as well as at your members.